Claude Approvals is a check that appears on GitHub pull requests and reports who still has to approve each one. The people required come from a policy file, `.claude/approvals.yml`, which the repository keeps in its root on the default branch. On a pull request, the result appears under the check name **Claude Approvals**. A policy can begin in observe mode, where the check shows what the policy would decide and normally counts as passing.